# The Server Side of an MCP App

An MCP App is interactive UI that an MCP server renders inside a Claude conversation. On the server it has two parts: a resource whose content is HTML, and a tool that names that resource. The JavaScript quickstart for MCP Apps builds both in `server.mjs`, using the `1.x` line of `@modelcontextprotocol/ext-apps`, which pairs with the `1.x` MCP SDK.

The helpers arrive in one extra import, placed with the existing `@modelcontextprotocol/sdk` imports of `McpServer`, `StreamableHTTPServerTransport` and `createMcpExpressApp`:

```js
import { registerAppTool, registerAppResource, RESOURCE_MIME_TYPE } from '@modelcontextprotocol/ext-apps/server';

const DICE_UI = 'ui://quickstart/dice';
```

MCP App resources are addressed with the `ui://` scheme. The quickstart keeps the address in one constant, `DICE_UI`, and reuses it in three places: the tool's metadata, the resource registration and the `uri` of the returned content.

The tool is registered with `registerAppTool(server, 'roll_dice', config, handler)` in place of `server.registerTool`. Beside `title`, `description` and `inputSchema`, the config gains one entry that tells the host which resource renders this tool:

```js
_meta: { ui: { resourceUri: DICE_UI } },
```

The resource is registered inside `buildServer()`, ahead of `return server;`. `DICE_HTML` is a string constant holding the page's markup:

```js
registerAppResource(server, 'Dice view', DICE_UI, { description: 'Interactive view for roll_dice' }, async () => ({
  contents: [{
    uri: DICE_UI,
    mimeType: RESOURCE_MIME_TYPE,
    text: DICE_HTML,
    _meta: { ui: { csp: { resourceDomains: ['https://unpkg.com'] } } },
  }],
}));
return server;
```

Five arguments go to `registerAppResource`, in order: the server, a name for the resource, the `ui://` URI, a metadata object carrying a description, and an async callback that produces the contents.

Once the edits are saved, `node --check server.mjs` catches typos. Silence from that command means the file parses.